**What replaced error `-32042` in MCP URL mode elicitation**

A Model Context Protocol (MCP) server that needs URL mode elicitation answers with an `InputRequiredResult` (`resultType: "input_required"`) under the specification revision dated 2026-07-28, not with an error. SEP-2322 dropped three items that had arrived in 2025-11-25: the `elicitationId` field on URL mode elicitation requests, the `notifications/elicitation/complete` notification, and the error with code `-32042`, whose name was `URLElicitationRequiredError`.